**Encryption keys** is the area of the Claude Console where Claude Platform administrators add and verify customer-managed encryption keys (CMEK), such as a key held in AWS KMS. It sits on the Data retention page, at `https://platform.claude.com/data-controls/retention#encryption-keys`. When that area doesn't show up on the page, choose **Organization** in the dropdown menu at the top.